# Decision guide: choosing a comparison basis for a variance

Every variance is measured against something. The variance-analysis skill in Anthropic's finance plugin (knowledge-work-plugins repository) describes five comparisons and the purpose that each one serves. The choice starts from the question being asked.

**Is the audience the board, or is the decision about annual performance or compensation?** Use Actual vs Budget. The budget is fixed at the beginning of the year and is typically not changed.

**Is the goal to manage operations or catch emerging issues?** Use Actual vs Forecast. Unlike the budget, the forecast is updated periodically, monthly or quarterly, so that it reflects current expectations.

**Is the question how expectations have moved since planning?** Use Forecast vs Budget, which is also useful for finding problems with planning accuracy.

**Is the budget not meaningful, as with a new business line or after an acquisition?** Use Actual vs Prior Period, the comparison suited to trend analysis and sequential performance.

**Is the interest in year-over-year growth, or in a seasonality-adjusted view?** Use Actual vs Prior Year.

When both the budget and the forecast matter, the skill's three-way comparison framework places them in a single table, with each variance given in dollars and in percent:

| Metric | Budget | Forecast | Actual | Bud Var ($) | Bud Var (%) | Fcast Var ($) | Fcast Var (%) |
|---|---|---|---|---|---|---|---|
| Revenue | $X | $X | $X | $X | X% | $X | X% |
| COGS | $X | $X | $X | $X | X% | $X | X% |
| Gross Profit | $X | $X | $X | $X | X% | $X | X% |

The skill assists with variance workflows but does not give financial advice, and its analyses should be reviewed by qualified financial professionals before use in reporting.